**Q: I administer Claude Code for a team and restrict plugin marketplaces through managed settings. I believe those restrictions also apply when a plugin updates in the background, not only at install time. Correct?**

Correct, as of Claude Code 2.1.117. That release began enforcing two managed settings for plugin marketplaces, `blockedMarketplaces` and `strictKnownMarketplaces`, on four operations: plugin install, update, refresh and autoupdate. Autoupdate is the automatic case you are asking about, so it is covered along with the other three. Anthropic's changelog puts it this way: "Managed-settings `blockedMarketplaces` and `strictKnownMarketplaces` are now enforced on plugin install, update, refresh, and autoupdate". Confirm that the machines you manage run 2.1.117 or later if you rely on this enforcement.